**Practice problems: counting days in an EFS bucket**

These problems use the Terraform setup for an Enterprise Frontier Safeguards (EFS) bucket in Amazon S3 on Claude Platform. A noncurrent version is what remains after a file expires.

**1. With default values, how long does a transcript last?** It expires after 28 days, and its noncurrent version expires 3 days later. `transcripts_expiry_days` accepts 1 to 28 and changes only when Anthropic gives you another number.

**2. `review_expiry_days` is 20 and `transcripts_expiry_days` is 28. When does a review summary expire?** It expires after 20 days, the shorter of the two, and stays noncurrent for at most 3 days.

**3. `review_expiry_days` is 90. What happens to a notice?** It expires 90 days after it was written or replaced, then remains noncurrent for another 90 days unless you delete all its versions. Cases and your responses behave the same way.

**4. Suppose Anthropic tells you the time to respond to a case is N days. What is the lowest safe setting?** N + 8. Every object whose name starts with `review-` expires even if its review is unfinished. The range is 1 to 9999, the default is 2555, and a lower number also reaches existing files and their earlier versions.

**5. An object version under `media/` is permanently gone. Could maintenance have removed it?** No. That role only soft-deletes, under `slab/`, `media/` and `slab-manifest/`. Among the retained-data roles, media-erasure deletes `media/` versions permanently, and the same rules hold under `safeguards-data/`.

**6. Which of these removals appear in CloudTrail data events?** With data events on, a delete by a role is logged with its source identity, such as `anthropic-efs-purge` for media-erasure. The lifecycle expiries in problems 1 to 3 are not logged there.